Step 3 of the `deposition-prep` workflow, "Build topics," belongs to the litigation-legal plugin in Anthropic's claude-for-legal repository. It organizes deposition topics around the case theory in five groups: background, good facts, bad facts, impeachment and the pivot fact, which is the fact the case turns on. Background always comes first, to lock in uncontroversial facts before the witness is defensive. It covers role, tenure, responsibilities, reporting structure and how the witness interacted with the key players.